**The `install-plugin` URL in the Claude Code VS Code extension**

`vscode://anthropic.claude-code/install-plugin` is a URL handled by the Claude Code extension for VS Code. You give it to another person to send them straight to installing one specific plugin. A required `plugin` query parameter names the plugin, and an optional `marketplace` query parameter gives the source of the marketplace that lists it. The link doesn't install anything on its own: it opens the plugins dialog, and the recipient has to pick a scope first.

```text
vscode://anthropic.claude-code/install-plugin?plugin=code-review&marketplace=anthropics/claude-plugins-official
```